**Q: I need an allowlist in my config so we only send effort to models that take it. What goes in it?**

These model IDs support the effort parameter, Claude's control for token spending per response:

- **Fable:** `claude-fable-5-2`, `claude-fable-5-1`, `claude-fable-5`
- **Mythos:** `claude-mythos-5-2`, `claude-mythos-5-1`, `claude-mythos-5`, `claude-mythos-preview`
- **Opus:** `claude-opus-5-6`, `claude-opus-5-5`, `claude-opus-5`, `claude-opus-4-8`, `claude-opus-4-7`, `claude-opus-4-6`, `claude-opus-4-5-20251101`
- **Sonnet:** `claude-sonnet-5-6`, `claude-sonnet-5-5`, `claude-sonnet-5`, `claude-sonnet-4-6`
- **Haiku:** `claude-haiku-5-5`

That is 19 IDs. Being on the list means the model accepts the parameter, not that it accepts every level, since `xhigh` and `max` aren't available on all of them.